Members of a Claude Enterprise organization can't turn artifacts into desktop apps until an owner goes to Organization settings > Artifacts and switches the capability on. Members on a Team plan can install such apps without that step, although their apps can't get full access to the computer, the top permission tier, before an admin enables it. Both defaults apply to Install as app, which is in beta.